An on-call investigation of rising CI failures can run in a fixed order, and one fictional example shows it from alert to resolution. The responder begins by comparing each pipeline's failure rate with the previous day's, using `sum(ci.test.failures) by (pipeline)`. Next comes a look at releases and at recent merges touching `ci/` paths, then a read of a complete failure log from the log store rather than only the summary. With the root cause named and the fix handed to its owner, the incident closes once metrics return to baseline. This thread is INC-2006, a made-up test fixture stored in `anthropics/oncall-kit` at `test-fixtures/corpus/threads/INC-2006.md`.